**My user settings have a list of allowed sandbox domains in Claude Code. If a project defines its own list, does it overwrite mine?**

The lists are combined. Claude Code merges the array sub-keys of `sandbox.network`, such as `allowedDomains` and `deniedDomains`, across settings scopes. Suppose `~/.claude/settings.json` allows `github.com` and the project's `.claude/settings.json` contains this:

```json
{
  "sandbox": {
    "network": {
      "allowedDomains": ["*.npmjs.org"]
    }
  }
}
```

Sandboxed commands then have both entries pre-allowed. A project can therefore add domains to your user list, unless Claude Code is ignoring repository entries, in which case the project's additions don't count. Also, when `allowManagedDomainsOnly` is set, `allowedDomains` comes only from managed settings.